Workload Identity Federation, abbreviated WIF, serves CI and other non-interactive workloads that call the Admin API, Claude Platform's interface for managing an organization in code. Such a workload mints its `org:admin` access token with WIF and skips the interactive `ant auth login` sign-in of the `ant` CLI. The minted token is sent in the `authorization: Bearer` header, like any `org:admin` access token.